# What "published" means in the Compliance API activity feed

The Compliance API activity feed, read with GET `/v1/compliance/activities`, includes an activity type named `claude_artifact_published`. It records that a new version of an artifact was published, but the moment it marks depends on where the artifact was made.

An artifact created in a chat produces this activity when it is made publicly viewable. For those artifacts, publishing is the step that exposes them.

An artifact created outside a chat produces the activity when it is saved, and saves of private artifacts count too. For some of these artifacts, an edit to stored content that makes no new version is recorded as well. Those edits, along with automatic saves made while a person keeps editing, may be logged periodically for that person instead of once per save. A `claude_artifact_published` record for a non-chat artifact is therefore not evidence that the artifact became public.

Access is tracked by a different activity. When someone changes who can reach an artifact, the feed writes a separate `claude_artifact_sharing_updated` activity, and the publish activity does not record that change.

Four fields describe the publish itself:

| Field | Meaning |
|---|---|
| `artifact_type` | The kind of artifact, such as code, html or react |
| `claude_published_artifact_id` | The published artifact the activity concerns |
| `claude_artifact_version_id` | Optional; the version this publish recorded as live |
| `is_redeploy` | Optional; `true` if an existing artifact was updated, `false` if the publish created it |

Both optional fields can be missing or null, so a reader should treat a missing `is_redeploy` as unknown.